**Controlling users and cost in allowed Claude Tag channels**

Choosing the Slack channels where Claude Tag responds settles where it works, but by default anyone in those channels can address it. Narrowing the audience takes the restriction toggle, which an Owner of the Claude organization turns on: **Restrict to your organization** on the Team plan, or **Restrict to roles with Claude Tag access** on the Enterprise plan. Putting a ceiling on one channel's spending is a separate step, done by setting a per-channel spend limit.